Benoît wants to see what each kind of modern MCP rejection looks like on the wire, and he was about to break his own museum-guide server four different ways to find out.

A test server in the MCP Inspector repository does it for him. With the repository cloned and its test servers built, he runs this from the repo root:

```bash
node test-servers/build/server-composable.js --config test-servers/configs/modern-network-http.json
```

It serves four tools for the modern (2026-07-28) era, one per error class. Each produces a real HTTP status plus a JSON-RPC error body:

- `trigger_header_mismatch` returns `400` with `-32020`.
- `trigger_missing_capability` returns `400` with `-32021`.
- `trigger_unsupported_version` returns `400` with `-32022`.
- `trigger_method_not_found` returns `404` with `-32601`.

He switches **Protocol Era** from the default `legacy` to `modern`, then reads each status in the **Network** tab and each error in the **Protocol** tab.